To talk to Claude from inside another Mac app, press Caps Lock once before speaking and a second time when finished. The key does this only after the option has been enabled in Settings. Voice and dictation are offered on the web, on phones, and on the desktop, although Linux (beta) doesn't have dictation yet. What the Claude desktop app adds is fast access to them from any app, and the Caps Lock method is the Mac way of speaking to its pop-up window, quick entry.